A rule matching names that end in `-draft.docx` can fail on long file names, which may be shortened, usually keeping the extension but not necessarily the text before it. A size comparison must handle `null`, sent when Anthropic doesn't yet know the size, and the number may be one the caller reported. The type is detected from bytes where possible, otherwise claimed by the caller, otherwise `application/octet-stream`. In Inference hooks file frames (Claude Enterprise only, beta file checks), these are `file_name`, which the caller or upload route sets, `size_bytes`, and `media_type`.